A first-time open-source contributor browsing the Claude Cookbooks issues wants something small enough to fix over a weekend and is trying to work out what the tags on each issue mean.

Step five of the review-issue command in anthropics/claude-cookbooks (`.claude/commands/review-issue.md`) has Claude recommend labels based on issue type, and it defines seven:

- `bug`: bug reports
- `enhancement`: feature requests or proposals
- `question`: questions
- `documentation`: docs improvements
- `duplicate`: already exists
- `wontfix`: won't be addressed
- `good first issue`: simple fixes for new contributors

For his weekend, `good first issue` is the label meant for him, while `wontfix` and `duplicate` mark issues that won't be addressed or already exist. At this step Claude only suggests labels; adding them comes later, once the user running the command approves.